Knitting-pattern conversions for a yarn shop run in bulk under a spending cap. The developer marks a batch "failed" when the cap is hit and asks the owner to upload the patterns again, which discards work that could have continued.

Reaching the budget of a Claude Managed Agents (beta) session doesn't end its dynamic workflow runs, the jobs that the agent spreads over many threads. Every open run pauses and stays open, and each run that wasn't already idle gets a `workflow_run.status_idle` event. "Paused" is the accurate label, and raising or removing the budget resumes the runs that the budget paused.

The pause has a time risk. It might not stop the run's lifetime, 24 hours by default, from passing, so a run left paused can end with `timeout_error`. The shop owner should be prompted to decide promptly.